**Joining versus starting a meeting in the Zoom Meeting SDK React Native wrapper**

The React Native wrapper for the Zoom Meeting SDK has two methods for entering a meeting, `joinMeeting(config)` and `startMeeting(config)`. The Wrapper API Reference in the partner-built Zoom plugin for Claude gives both the same return type, `Promise<number>`. That sets them apart from `updateMeetingSetting(config)` and `cleanup()`, which return `void`. Where the two differ is in the config object that each one accepts.

| Field | `joinMeeting` | `startMeeting` |
|---|---|---|
| `userName` | required | required |
| `meetingNumber` | required | optional |
| `zoomAccessToken` | optional | required |
| `vanityID` | optional | optional |
| `password` | optional | not listed |
| `webinarToken` | optional | not listed |
| `joinToken` | optional | not listed |
| `appPrivilegeToken` | optional | not listed |
| `inviteContactId` | not listed | optional |

The reference titles these lists "highlights", so "not listed" means only that the field is absent from that method's highlights.

Each method has exactly two required fields, and `userName` is one of them in both cases. The other requirement swaps: a join cannot omit `meetingNumber` but may omit `zoomAccessToken`, and a start cannot omit `zoomAccessToken` but may omit `meetingNumber`. The only field that is optional on both sides is `vanityID`. Joining has six optional fields in all, against three for starting. Four of the join options (`password`, `webinarToken`, `joinToken` and `appPrivilegeToken`) appear for joining alone, and `inviteContactId` appears for starting alone.